**One question, two calculator requests**

"What's 10 + 10 and what's 30 + 30?" is a single user message that contains two sums. Sent to the Claude API along with a calculator tool, it might come back with two separate requests to run that calculator, for instance one with the ID `ab3` for the first sum and one with the ID `po9` for the second. Those requests are tool use blocks, and the pair shows that Claude can request multiple tool calls in the same response.